After changing a few lines in one module, a backend developer at a media company waits while every test in the repository runs, most of them unrelated to his edit. He wants feedback sooner.

CircleCI's Smarter Testing feature addresses that wait. Smarter Testing is CircleCI's name for predictive test selection, which runs only the tests that are new or impacted. According to the CircleCI case study on claude.com, customers who use Smarter Testing saw a 75% reduction in average test run time. The case study also puts it in terms of time-to-feedback, which Smarter Testing cut by an average of 75% and by up to 97%. The 97% figure is the upper end of the results, while 75% is the average.